**Q: When I unpause a Managed Agents deployment, do I pass the agent ID in a JSON body?**

No on both counts. The beta Unpause Deployment endpoint of the Claude API identifies its target by `deployment_id`, a string that uniquely identifies the deployment you want to unpause. It is the only path parameter, and it goes in the URL:

```
POST /v1/deployments/depl_011CZkZcDH3vPqd7xnEfwTai/unpause
```

The agent and the deployment are separate objects. A deployment is a configured instance of an agent and has its own ID. In Anthropic's sample response the deployment's ID begins with `depl_`, while the agent it refers to has an ID beginning with `agent_`. Use the deployment's ID in the path.